`SessionThread.agent` describes the agent behind a thread in a Claude Managed Agents (beta) session. On an ordinary thread it is a resolved snapshot of that agent's config, with `id`, `name`, `model`, `system`, `tools`, `skills`, `mcp_servers` and `version`. On an advisor thread, which serves an advisor that the agent consults mid-turn, it has just two fields:

```
{"type": "advisor", "model": ...}
```

Threads of agents that a workflow or the coordinator defines use a third shape, the `inline` form.